**We're on Claude Enterprise, and I'd rather people's everyday chats didn't start on the priciest model. I heard I can pick the starting model, and that it reaches Cowork and Claude Code too, not only chat. Did I hear correctly?**

Yes. Claude Enterprise admins can set the model that new conversations start with, and that default applies across chat, Cowork, and Claude Code. Anthropic's stated purpose for the setting is that routine work doesn't default to the most expensive option. It was announced in the Claude changelog on July 1, 2026, together with model entitlements, the beta feature that lets Enterprise admins control which models and effort levels are available to their users. The default sets the starting model for new conversations, while model entitlements determine which models and effort levels users can use at all.